A Claude Console organization, an organization not on Claude Enterprise, and one whose Security posture page is turned off cannot be read through the Compliance API's Security posture results endpoint. Neither can the parent organization, an organization under a different parent, a deleted or nonexistent one, one outside a single-organization key's coverage, or one that has Security posture but that the endpoint does not serve. A non-UUID `organization_id` fails the same way, as does a request whose availability check could not complete, though that one can succeed later. All of these return 404 `not_found_error`.